**Q: Leaving `/claude-api latency-optimize` running while I'm out for the afternoon. I expect a new branch with the changes when I'm back. Correct?**

You won't find a branch. When you're away, this claude-api skill workflow leaves your application's files exactly as they were. It makes and times each change in a copy of the project, placed in a temporary directory that the session can already write to, and it doesn't use a new branch for this.

What you get back is a patch file for every change, with the timing code included. Billed Claude API runs still need approval, so name a budget before you leave: it covers every run inside it and nothing beyond it.